Overlap between a Slack channel setup request and some other change ends in status `409` in the Claude Tag API (beta, Claude Enterprise organizations only). No setting gets stored, apart from the reply mode exception, and the channel might have been removed or replaced. The message is "the settings changed while this request ran; read them again and retry", "the place was removed while this request ran; read it again and retry", or "the channel changed while this request ran". If the setup is still wanted, resend it. The code is `slack_channel_set_up_settings_conflict`.